`domains.retrieve(domain_id, *, bundle_id)`, `domains.update(domain_id, *, bundle_id, **params)` and `domains.delete(domain_id, *, bundle_id)` operate on a single domain of a Claude Tag bundle. They are beta methods of the Anthropic Python SDK and share the path /v1/organizations/claude_tag/bundles/{bundle_id}/domains/{domain_id}. The verbs are GET, POST and DELETE, in that order. `retrieve` and `update` return `BetaClaudeTagBundleDomain`, whereas `delete` returns `BetaClaudeTagDeletedBundleDomain`. With an SDK `client` and request parameters in `params`:

```python
domains = client.beta.organization.claude_tag.bundles.domains

domains.retrieve(domain_id, bundle_id=bundle_id)
domains.update(domain_id, bundle_id=bundle_id, **params)
domains.delete(domain_id, bundle_id=bundle_id)
```